Gustavo administers his company's AWS account and is writing a checklist for developers who want to call Claude from there. His draft opens with credentials and creating a client object, and new hires stall on fresh laptops because nothing is installed.

The route he is describing is Claude through Bedrock, and his list skips the prerequisites. The Claude Cookbook guide "Retrieval augmented generation" (July 2, 2024, written for older Claude 3 models) named two initial setup steps:

1. Install and configure the AWS CLI.
2. Install an SDK for accessing Bedrock.

Authentication and client creation came after these. With the AWS CLI in place, this command listed the available Claude models, with `<region>` replaced by a region such as `us-west-2`:

```
aws bedrock list-foundation-models --region=<region> --by-provider anthropic --query "modelSummaries[*].modelId"
```